**Bull, Base and Bear compared: the Scenarios tab in the initiating-coverage skill**

Step 8 of Task 2 (Financial Modeling) in the initiating-coverage skill tells Claude to build a Scenarios tab. The skill ships in the equity-research plugin of Anthropic's anthropics/financial-services GitHub repository. The tab holds three scenarios with different assumptions, named Bull, Base and Bear, and it has three parts: an assumptions table, an output table and a documented rationale for each case.

The three cases differ in what their written rationale must describe:

| Case | What the rationale describes |
|---|---|
| Bull | Optimistic but achievable assumptions |
| Base | The most likely scenario |
| Bear | Downside risks and triggers |

Both tables give each case its own column, but they differ in content:

| | Assumptions table | Output table |
|---|---|---|
| Revenue | Revenue CAGR (2025-2029) | 2029E revenue ($M) |
| Profit | 2029E gross margin, 2029E EBITDA margin | 2029E EBITDA ($M), EBITDA margin, net income ($M), EPS |
| Spending and cash | CapEx as % of revenue | 2029E FCF ($M), FCF margin, cumulative FCF 2025-2029 ($M) |

CAGR is compound annual growth rate, and EBITDA is earnings before interest, taxes, depreciation and amortization. CapEx means capital expenditures, EPS means earnings per share, and FCF means free cash flow. The E in 2029E marks an estimated year.

The assumptions template ends with the placeholder `[Add other key assumptions]`, so its four listed rows can be extended. The 2029E EBITDA margin is the one measure that appears in both templates, once as an assumption and once as an output.